To learn which type of work is behind Claude Tag's channel spend in Slack, an organization can view that spend sorted by kind. Work that people asked for counts as Engaged, work Claude took up by itself as Proactive, recurring scheduled work as Scheduled, and unbilled channel reading as Monitoring. This four-way split appears on the Claude Tag analytics page, `claude.ai/analytics/claude-tag`, which refreshes once a day.